**The agent keeps going while a call sits unanswered**

A stream shows the agent still working, a tool call from earlier has no answer, and the client is blocked waiting for a `requires_action` idle event that hasn't come. The fix in Claude Managed Agents (beta) is to answer every call on its own tool-use event, since the idle event may be long delayed or never sent. After reconnecting, don't assume `stop_reason.event_ids` names every waiting call either. Both behaviors are properties of sessions that use async tools.